The zip has just landed in Hana's downloads folder. She is a freelance translator who built a glossary-checking plugin, a package of skills, commands, and connectors, with **Create with Claude** in claude.ai. She then asked Claude in the same conversation to give it to her as a folder for Anthropic's directory. She has never looked inside a plugin and doesn't know how to tell whether anything is missing.

Before going further with the submission, she checks that the zip has these four things:

```text
.claude-plugin/plugin.json
skills/
README.md
LICENSE
```

The first is the plugin's manifest, and `skills/` is a folder. With all four present, Hana moves on to reviewing `plugin.json` and the README, then pushes the folder to a public GitHub repository, since a GitHub repository is where the directory reads plugins from.